A contractor building meeting-room software for a logistics firm has his SDK pointer in hand but wonders how to start the library up, how to wind it down, and how he will learn whether either step failed.

On the Zoom Video SDK for Windows, the main interface `IZoomVideoSDK` has two lifecycle methods, as the Zoom plugin's Windows API reference in anthropics/knowledge-work-plugins lists them:

```cpp
virtual ZoomVideoSDKErrors initialize(ZoomVideoSDKInitParams& params) = 0;
virtual ZoomVideoSDKErrors cleanup() = 0;
```

`initialize` is called once and receives a `ZoomVideoSDKInitParams` struct by reference; its `domain` field is required and set to `L"https://zoom.us"`. `cleanup` takes no arguments. Each returns a `ZoomVideoSDKErrors` value, so he can store and inspect the result of both calls:

```cpp
ZoomVideoSDKErrors started = sdk->initialize(params);
ZoomVideoSDKErrors finished = sdk->cleanup();
```